CCPA / CPRA (California Consumer Privacy Act / California Privacy Rights Act) gives consumers several rights, as listed by the `compliance-check` skill in Anthropic's Legal Productivity Plugin. Consumers have the right to know what personal information is collected, used and shared, the right to delete it, and the right to opt out of its sale or sharing. The CPRA added the right to correct inaccurate personal information and the right to limit use of sensitive personal information to specific purposes. Businesses cannot discriminate against consumers who exercise their rights.